# How to take a change from issue to pull request with Claude Code

Claude Code, Anthropic's coding product, works with GitHub, GitLab and your command line tools to turn issues into pull requests (PRs), which are proposed code changes submitted for merging.

1. **Open Claude Code where you work.** In the terminal it works with your CLI (command line) tools alongside popular IDEs. VS Code, Cursor and Devin Desktop have a native extension, and JetBrains IDEs have a terminal plugin.

2. **Hand over the problem.** Claude Code reads issues, writes code and runs tests. In a terminal illustration on Anthropic's product page, the user asks, "the login test fails in CI, can you fix it?" Claude Code runs `gh run view 482136 --log-failed`, finds `FAIL login.test.ts: 401 Unauthorized`, and changes one line in `src/auth/request.ts`:

```diff
- const { token } = session
+ const { token } = await refresh(session)
```

   It then reports, "The token expired mid-test. It now refreshes first."

3. **Stay reachable on longer jobs.** For refactors and migrations that run for multiple hours, Anthropic says Claude Code is designed to follow imports across the repository, run your tests and keep going when something breaks. It checks with you when it needs a decision.

4. **Have it open the pull request.** Opening PRs is part of the same workflow.

5. **Use the review features if you qualify.** For Team and Enterprise plans using GitHub, Code Review checks pull requests for bugs, and Claude Ship, which is in beta, helps get them ready to merge.